Cloud platform ZDR (zero data retention) for a company's end customers might depend on setup by the Anthropic account team, and that setup might have to come first. So a company serving Claude on any cloud platform contacts the team before it accepts the Platform Zero Data Retention terms. Until the team confirms that ZDR is on for that platform, the company doesn't rely on it and doesn't move eligible traffic there. Amazon Bedrock might add one more step after acceptance: opting in at AWS.